**What does "Runs in each session" mean on a Claude plugin's connector?**

*New to this. One connector on the plugin's page has that label and the others don't.*

That label identifies a local connector. A local connector doesn't reach a service over the internet. It runs a program on a machine, which might be your own computer or a machine in the cloud. That makes it one of the parts of a Claude plugin that run code.

You won't always see the label. A plugin's page shows a local connector in one of two ways: it marks it **Runs in each session**, or it lists it apart from the plugin's other connectors. Look for either sign when you check what a plugin includes.